**What happens if I type something while Claude Code is waiting out a usage limit?**

*Also, can I quit, come back later with a resume, and have it still waiting?*

When Claude Code is waiting for a claude.ai usage limit to reset so it can continue your task, sending a prompt ends that wait: your prompt goes out instead. Should that prompt run into the limit as well, it isn't lost. It remains in the conversation, and Claude Code begins waiting again.

Quitting is different. Exiting Claude Code ends the wait without continuing the task, and resuming the session later does not restart it. Leave the session open if you want the task to continue after the reset.